**Before-and-after: swapping the model in a thinking-off classifier (Python SDK)**

A support tool sorts tickets with the Claude Messages API and skips thinking, the reasoning that Claude can do before it answers. Its original version runs on Claude Haiku 5.5:

```python
client = anthropic.Anthropic()

prompt = (
    "Classify this support ticket as billing, bug, or feature "
    "request. Reply with the label only: The export button crashes the app."
)

response = client.messages.create(
    model="claude-haiku-5-5",
    max_tokens=1024,
    thinking={"type": "disabled"},
    messages=[{"role": "user", "content": prompt}],
)

for block in response.content:
    if block.type == "text":
        print(block.text)
```

Moving this tool to Claude Sonnet 5.5 takes two edits. The switch lives in `thinking.type`, which has two off values, `"disabled"` and `"between_tools"`. Each model accepts one of them or neither, and none accepts both, so the value has to travel with the model name:

```python
response = client.messages.create(
    model="claude-sonnet-5-5",
    max_tokens=1024,
    thinking={"type": "between_tools"},
    messages=[{"role": "user", "content": prompt}],
)
```

Several things stay the same in both versions. The client, the `max_tokens` value and the `messages` list are unchanged, and the loop still prints `block.text` for every block whose type is `"text"`. The `thinking` object also keeps its single key, because it takes no field besides `type` once either off value is set.

One condition carries over as well. Effort is a separate Claude setting that is lowered for faster or cheaper responses, and both Claude Haiku 5.5 and Claude Sonnet 5.5 allow thinking to be off only at `high` effort or lower. A tool that runs above `high` needs its effort reduced before either request is valid.